**Shipping an update to an uploaded plugin**

To update a plugin that was uploaded as a ZIP file to a Claude Team or Enterprise organization, upload the revised file under the same plugin name and skip any cleanup. Claude stores it as a new version, and the versions that came before remain. There is no need to remove the existing plugin first. This is how same-name uploads behave in a manual marketplace.